The dynamic workflows feature of Claude Managed Agents (beta) targets three kinds of work: tasks with many pieces, parallel work, and long tasks that should finish sooner. A workflow is a program that runs many agents in phases, and a run is its background execution. The agent starts a run when its `system` prompt says the task calls for one. Developers follow a run by its phases and can read each of its threads. The feature needs the `multiagent_20261001` type, which Amazon Bedrock does not take.